**How does Solve Intelligence sum up its trust in Claude?**

The summary came from Angel Wang, Partnerships Lead at Solve Intelligence, a company that builds AI for patent drafting, prosecution, litigation and portfolio work. In Anthropic's case study Wang said: "There is zero margin for error in the patent world, so we need to have extremely high trust in Claude to perform. And Claude delivers." The statement is Wang's own assessment on behalf of the company. It describes an arrangement in which Claude does the heavy reading, searching and drafting in Solve Intelligence's product while the attorney makes every call.